**Page 1 of the Risk Assessment Document**

Page 1 of the Risk Assessment Document, from the risk assessment skill in Anthropic's Bio-Research plugin, is the Assumption Analysis Table. Each row gives an assumption, its type (Bio for biological reality, Tech for technical capability), its risk score (1 = very likely to 5 = very unlikely), the time to test it in months and notes giving the rationale for the score. A risk profile summary follows with five entries: total assumptions, high-risk (4-5) assumptions, late high-risk assumptions (>18 months), the critical path of dependent assumptions and an overall Green/Yellow/Red light assessment.